Zero data retention, abbreviated ZDR, is a data handling category for which a Claude Platform feature can be eligible or not eligible. One feature that falls outside it is the storage that keeps uploaded files for reuse by `file_id` across Claude requests. That storage is the Files API, served at `/v1/files`, and it carries no ZDR eligibility.